A nightly configuration check at a newspaper publisher ran cleanly in spring 2026. Now it fails with 403 Forbidden, though nobody touched the code. The check reads enforced settings from the Compliance API's effective organization settings endpoint, `GET /v1/compliance/organizations/{org_uuid}/settings`, with an older key whose only scope is `read:compliance_org_settings`.

That scope was the requirement before June 30, 2026, and it has since been retired. A key holding nothing but the retired scope is refused with 403 Forbidden. Making another key with the same permission is not possible either, because `read:compliance_org_settings` can't be selected or granted at key creation anymore.

The repair is a new Compliance Access Key with `read:compliance_org_data`, the scope the endpoint requires today. The developer creates it, replaces the key that the job sends in `x-api-key`, and reruns the check.